**`act.sub`: the session creator's ID**

`act.sub` is the field of the Claude Code self-hosted environment session token (the JWT in `CLAUDE_CODE_SESSION_ACCESS_TOKEN`) that identifies whoever created the session. It takes one of two forms. For a session a person created, it is that user's Anthropic user ID, written `user:<id>`. For a session created by the organization's service identity, it is `agent:<id>`. Self-hosted environments, which run Claude Code cloud sessions on infrastructure you operate, are in public beta on Team and Enterprise plans.